Input token totals for a cached Claude API conversation can include content that never reappears to the developer. In a tool loop with thinking, for instance, the stored history contains the reasoning Claude did before its tool calls, and a cache read counts that reasoning as input tokens. The unseen portion of the count comes from cached thinking blocks.